**In keyword search, I'd expect the words that show up most across my documents to count the most. Is that how BM25 scores them?**

It works the other way around. BM25 (Best Match 25), a lexical search algorithm used in retrieval-augmented generation (RAG) pipelines, weights terms by rarity across all documents. Its key insight is that a rare term like "INC-2023-Q4-011" matters much more for search than common words like "a" or "the".

Anthropic's Claude with Google Cloud's Vertex AI course illustrates this with the query "a INC-2023-Q4-011". The word "a" has frequency 5 and gets low importance, while "INC-2023-Q4-011" has frequency 1 and gets high importance. BM25 then returns chunks containing more instances of the higher-weighted term.